Developers who handle a complex task in one request to Claude face two weak choices. Keeping the prompt short leaves Claude with heavy analysis and little guidance on how to do it. Adding detailed criteria for each option supplies the guidance, but the prompt grows so large that Claude can become confused while balancing several complex analyses at once. The pattern that avoids both problems is the parallelization workflow: separate specialized requests run in parallel, and a final step combines their results.